Managed Agents sessions don't work in a Claude Platform workspace after Enterprise Frontier Safeguards (EFS) is switched on. The effect on Claude Managed Agents has two sides: attempts to start a new session are refused, and sessions created earlier in that workspace no longer take new messages. New sessions are one example among several features that an EFS workspace refuses, so they aren't the only thing to check beforehand.